# Listeners that may never fire on Android

A product designer wants her company's coaching app to update its own screen whenever something happens inside an embedded Zoom meeting. The developer estimating the work, Kenji, sees code for sending events in the Android part of the library and assumes the feature will be quick.

He should check that assumption against the React Native Meeting SDK notes in the Zoom partner-built plugin, part of the anthropics/knowledge-work-plugins repository. According to those notes, the wrapper's Android bridge includes emitter plumbing, meaning code for emitting events, but its supported event set is empty. The notes say not to assume parity with native event coverage without custom extension.

The presence of emitter code is therefore no evidence that native events reach the React Native layer on Android. If the design depends on events from the native SDK, Kenji's estimate should allow for custom extension of the wrapper.